To tell from Terraform whether an Anthropic environment has been archived, check whether its archive timestamp is null: a null value means it is not archived, and otherwise the value is the RFC 3339 time of archiving. That attribute is `archived_at` on the `anthropic_beta_environment` data source. The same data source reports creation and last-update times as RFC 3339 strings in `created_at` and `updated_at`. It belongs to Anthropic's Terraform provider, now in public beta.